Olek is building a helper for a museum's visitor desk. He has no log of past visitor questions, and after an hour of typing test cases from imagination he has only a dozen.

The Claude Cookbook recipe "Building evals" (March 3, 2024) acknowledges this bottleneck. An eval, a scored test of model output, needs questions and golden answers, the references that outputs are compared against. Writing them can be quite time consuming without an existing dataset or a way to create one that avoids manual writing. The recipe's suggestion is to consider using Claude to generate the questions.

Olek can describe the visitor desk task to Claude, ask for a batch of test questions, and pair them with golden answers. The effort is typically a one-time fixed cost, because questions and golden answers very rarely have to be rewritten.